# Code review: credential entries in a project's Claude Code settings

A pull request adds this to the project's `.claude/settings.json`, aiming to protect secrets from Claude Code's sandboxed commands on Linux:

```json
{
  "sandbox": {
    "credentials": {
      "files": [
        { "path": "~/.aws/*", "mode": "mask" },
        { "path": "~/.config/gh/hosts.yml", "mode": "mask" },
        { "path": "~/.pgpass", "mode": "deny", "injectHosts": ["api.github.com"] }
      ]
    }
  }
}
```

**Wrong file for masks.** `sandbox.credentials.files` is allowed in any settings file, but Claude Code drops `mask` entries from project and local settings. Only the `deny` entry survives here. Move the masks to user or managed settings.

**The glob will not mask.** A `mask` entry falls back to `deny` for paths such as a glob, a file over 8 MiB, or a non-UTF-8 file, so list each file individually. Take care with `~/.aws`, which is hidden by default: on Linux and WSL2, masking a file in such a directory can make the rest of it readable.

**Dead field.** Claude Code accepts but ignores mask fields on a `deny` entry, so remove `injectHosts` from `~/.pgpass`.

**No substitution path.** Masking shows commands a placeholder, and only the sandbox proxy swaps the real value into requests. Add `"network": {"tlsTerminate": {}, "allowedDomains": ["api.github.com"]}` under `sandbox`. `allowPlaintextInject` is the alternative for plain-HTTP test networks.

**Suggested `gh` entry.** This version masks the `oauth_token` value and its copies, and makes the file unreadable if the pattern matches nothing:

```json
{
  "path": "~/.config/gh/hosts.yml",
  "mode": "mask",
  "extract": "oauth_token:\\s*(\\S+)",
  "maskDuplicates": true,
  "onExtractNoMatch": "deny",
  "injectHosts": ["api.github.com"]
}
```